An aquarium-care assistant fetches water-test readings through a tool, reasons about them with thinking enabled, and then waits for the fishkeeper's next question. Its developer is choosing between Claude Haiku 4.5 and Claude Haiku 5.5 and wants long chats to stay cheap to resend.

Prompt caching on the Claude API reuses an unchanged prefix of the request, and the two models treat earlier reasoning differently. Claude Haiku 5.5 keeps previous-turn thinking blocks in context by default, as do Sonnet 4.6 and later and Opus 4.5 and later, Claude Opus 5.6 included. A typed question, meaning a user message that is not a tool result, leaves the cached messages valid on those models.

Haiku models through Haiku 4.5, and earlier Opus and Sonnet models, strip the previously cached thinking blocks on that same request. Everything after the first stripped block falls out of the cache. Haiku 5.5 suits this chat pattern.